**Our people always sign in through our My Domain page. For Claude Desktop's Salesforce connection, can I list that alongside login.salesforce.com?**

No. The value is written as a list, but the authorization server in the Salesforce MCP server entry takes exactly one URL. The standard value, `["https://login.salesforce.com"]`, sends users to the shared Salesforce login page. To send them to your org's My Domain login page, replace it with that URL, for example:

```json
["https://yourorg.my.salesforce.com"]
```

In the Enterprise Admin Console the field is **Authorization server**. With MDM or a bootstrap server it is `authorizationServer`, inside the `oauth` object of the `salesforce` entry under `managedMcpServers`.